To save time, a developer on a museum audio-guide project takes the JSON that the app already sends to the Claude API to create an agent and starts translating it into Terraform, field by field.

That shortcut is unreliable with the Anthropic Terraform provider (`anthropics/anthropic`, in beta), because a resource's arguments can have a different shape from the matching Claude API request body. An agent's `tools` entries are one example. In Terraform each entry is keyed by its type:

```hcl
{ agent_toolset_20260401 = {} }
```

The developer should set the API body aside and take the arguments from the resource's own page on the Terraform Registry. The same arguments are in `docs/resources/` of the `anthropics/terraform-provider-anthropic` repository, and that repository's `examples/` folder holds working configurations to start from.